A custom tool in a Claude Managed Agents session with async tools (beta) is one whose calls the client's own code answers. It can't send progress while it runs, because each call has only one result. To give the agent an update during the work, the client sends a message instead. The primary thread of the session reads that message, even when a subagent made the call that the update is about.